A Go service sends a tricky bug report to the Claude Messages API and gets back no usable answer, since the reasoning used up every token the request allowed. The developer can lower effort so that Claude thinks less, or use Resumable Messages (in beta) so that Claude continues that reasoning in a further request. The remaining option is a larger limit. Go and C# name that limit `MaxTokens`, Java uses `.maxTokens()`, PHP uses `maxTokens`, and the API field is `max_tokens`.